**Allowing a model family but blocking one version in Claude Code**

An admin may want Opus and Sonnet open to users while Opus 5.5 stays unavailable under any ID form, whether dated or provider-specific. A block list in managed settings does this, and its key is `deniedModels` (Claude Code v2.1.283 or later):

```json
{
  "availableModels": ["opus", "sonnet"],
  "deniedModels": ["claude-opus-5-5"]
}
```

The block wins over the `opus` entry in the allowlist. An allowlist is optional, since the block list functions without one. Any release that none of its entries block remains permitted.